**What goes in the `{plugin_id}` slot of the installation_settings URL: the name, or some ID?**

Use the Plugin's ID, a string that carries the prefix `plugin_`. In the Claude API's Plugins API, `plugin_id` is the only path parameter of List Plugin Installation Settings, `GET /v1/organizations/plugins/{plugin_id}/installation_settings`. With an ID such as `plugin_01JyHfbRkZvD1gW7oTqXc3Ne`, the full path is:

```
/v1/organizations/plugins/plugin_01JyHfbRkZvD1gW7oTqXc3Ne/installation_settings
```

Each setting in the response also reports the Plugin's ID in its `plugin_id` field. The ID has to belong to an organization-owned Plugin, since a member-owned Plugin returns 404 on this path. The Plugins API is for Claude Enterprise organizations only.